**Claude Fable 5.1 availability**

Claude Fable 5.1 (`claude-fable-5-1`), the model launched on September 1, 2026, for long-running agentic coding, knowledge work, and research, is available on five platforms:

- The Claude API
- Claude in Amazon Bedrock
- Claude Platform on AWS
- Claude Models on Google Cloud (Google managed)
- Claude in Microsoft Foundry

Claude in Amazon Bedrock and Claude Platform on AWS appear as two separate entries, and the model is offered through each of them.